An organization without a device management (MDM) tool can still govern parts of the Claude desktop app. Blocking other accounts is possible without MDM, and so is controlling the app's auto-updates, its workspace folders, local MCP servers and desktop extensions. The conditions are that the organization is on the Enterprise plan and the person making the change is an owner, working in Organization settings.